The Design plugin for Claude can be used for design critique. To illustrate this use, its Claude Marketplace listing gives the example prompt "Review this mockup for usability issues and consistency with our design system". That request asks for two checks on a mockup: whether it has usability problems, and whether it matches the team's design system.